A reliability engineer trying Claude on a failed machine wants to know what she will actually receive, so she can tell which pieces go to technicians and which go to planning.

The breakdown-diagnosis skill in Anthropic's Claude for Manufacturing plugin lists these outputs:

- Ranked candidate causes, each with evidence, what to check first, expected fix and repair path.
- Cited history: the prior work orders and close-out notes behind each candidate.
- A sensor observation summary, including when the data showed nothing.
- A figures block, backing counts, durations, ratios and absences.
- A preventive maintenance (PM) plan adjustment proposal, drafted for the planner.
- A downtime record for the production report.
- A bad actor ranking across all assets, in batch mode.
- The maintenance section of the Operations command-center page, showing the diagnosis and its current status.

That last page is produced as an artifact she places herself; nothing is written to a system.